**Q: I heard the Bash tool's time limit applies even when a command runs in the background. True? I'm wondering whether a full tau2-bench sweep fits in one launch.**

True, according to the tau2-bench reference of the eval-audit-and-sweep skill in Anthropic's "Picking the Right Model" workshop: the Bash tool has a hard 10-minute timeout even on background tasks. A subset of the sweep grid, such as one model at low concurrency, may finish under that limit. The full 14-cell × 3-trial grid usually will not. A cell here is one combination of model, thinking and effort settings, and a trial is an independent rerun.